**Inviting an admin gives me a 400, and `error.details.error_code` has nothing in it. How do I debug that?**

Begin with the credential and the address you send from, since the Admin API lets only some credentials manage admins in a Claude Console organization:

- An access token from `ant` CLI sign-in works if you're an admin, and it must come from a listed address when IP allowlisting is on.
- A federation rule's access token with `org:admin` doesn't work.
- An API key works only with the exception for API keys turned on; a personal or service account key also needs its linked account to be an admin.

When all of that checks out, your organization might not support managing admins through the API. Try the invite in the Claude Console.